**Q: If Claude spots a real bug partway through the Early Reachability Audit, I figure it starts coordinated disclosure with the upstream maintainers for me. Does it?**

It does not. The Early Reachability Audit, stage 2 of the Claude Security plugin's attack-surface-analysis skill, gives Claude three instructions when a likely vulnerability turns up mid-audit: flag it immediately, treat the details as sensitive, and leave all reporting to the user. Coordinated disclosure is explicitly included in what stays with you. A separate instruction covers external contact in general. If Claude is about to contact upstream, file a report or publish anything externally, it is told: "STOP, the user does this." You hear about the issue right away and decide how and when it gets reported.